A team running Claude on Google Cloud should check who manages the offering before choosing a search version. The Google managed option is limited to basic `web_search_20250305`, with no dynamic filtering of results by code, while the Anthropic managed option has no such limit. Microsoft Foundry carries the basic-only limit too, except for deployments hosted on Anthropic, which support dynamic filtering. On all of these, and on the Claude API and Claude Platform on AWS, the web search tool is stable.